`ZoomSDKManager.Instance` is the singleton through which a C# app reaches the C++/CLI wrapper around the native Zoom SDK, as shown in the SDK wrappers guide of the Zoom plugin (`partner-built/zoom-plugin` in anthropics/knowledge-work-plugins). The guide's WPF example imports the wrapper namespace, fetches the instance in the `MainWindow` constructor and attaches a handler to its `SessionStatusChanged` event.

```csharp
using ZoomVideoSDK.Wrapper;

public partial class MainWindow : Window
{
    private ZoomSDKManager _sdk;
    
    public MainWindow()
    {
        InitializeComponent();
        
        _sdk = ZoomSDKManager.Instance;
        _sdk.SessionStatusChanged += OnSessionStatusChanged;
    }
}
```